`forceLoginOrgUUID` is the key that an administrator adds to a computer's Claude Code managed settings when those settings stay beside the Enterprise Admin Console. It holds the organization's ID, and with it the computer follows the console too and refuses other organizations.

```json
{
  "forceLoginOrgUUID": "xxxxxxxx-xxxx-xxxx-xxxx-xxxxxxxxxxxx"
}
```

Keep the computer's managed settings only for something that the console can't set. If developers need an Anthropic API key, name the organization in `allowedAdminConsoleOrgUUIDs` instead.